**Q: The bucket we made for Enterprise Frontier Safeguards already came with a key. I assume I can register that same one as our workspace encryption key on Claude Models on Google Cloud (Anthropic managed)?**

That assumption is wrong: these must be two different keys. The bucket's own key gets created together with the bucket. The key you bring for Enterprise Frontier Safeguards (EFS, in beta) is a separate customer-managed key. Create it in Google Cloud KMS, then register it with Anthropic under **Encryption keys**, working from the Claude Console's Data retention page with **Organization** selected. Registering is a separate step from attaching the key to a workspace, which happens later when you turn on EFS. You can also skip this key, and the workspace then uses an Anthropic-managed one.